To start receiving Zoom event notifications without calling an API, you need a subscription name, an endpoint URL and a choice of events. Inside your app, the page for entering them is under Feature, then Event Subscriptions, and once the events are selected you save the subscription and activate it. All of this happens in the Zoom Marketplace portal (marketplace.zoom.us), following the procedure in the webhooks reference of the partner-built Zoom plugin in Anthropic's knowledge-work-plugins repository.